# Moving feature-rich Claude requests to batch processing

A Claude request that uses vision, a system message, several conversation turns or extended thinking can be processed asynchronously in a batch. So can tool use, covering every server tool: web search, web fetch, code execution, MCP connectors, advisor and tool search. Most beta features qualify too, as does Resumable Messages, a beta for continuing a long response in a later request. Nearly any Messages API request is valid input to the Message Batches API.